Jonas pastes a shell command from a colleague's document and asks Claude Code to run it exactly as written. It looks correct on screen, yet nothing executes, and he rereads it several times for a typo.

The trouble is a character he can't see. Claude Code does not run a command that contains either of two invisible characters: U+FEFF, the byte order mark, or U+180E, the Mongolian vowel separator. It reports the refusal with this wording:

```
command contains the invisible character U+FEFF (byte order mark) or U+180E (Mongolian vowel separator), and was not run
```

The words `was not run` tell Jonas that the command never executed. Sending the identical text again would carry the same hidden character, so the command needs to be written without it.